**Q: I'm new to Claude Code plugins. I'd like a visual way to go through feedback on a README and accept or decline each point. Does Anthropic's playground plugin have something for that?**

Yes. The playground plugin in Anthropic's claude-plugins-official GitHub repository includes a template called document-critique, located at `plugins/playground/skills/playground/templates/document-critique.md`. A playground is a self-contained HTML file with interactive controls, a live preview, and a prompt output that you copy back into Claude.

The document-critique template is meant for playgrounds that help review and critique documents. It names SKILL.md files, READMEs, specs and proposals, and it extends to any text that needs structured feedback with an approve/reject/comment workflow. It sits alongside the plugin's design-playground, data-explorer and concept-map templates.